Priya maintains an open-source charting library and has been sending Claude bug reports all week in one ongoing conversation. She hit her plan's limit earlier than she expected, and she can't tell whether one heavy task caused it or whether the coordination added up.

She is using Projects in Claude Code, in public beta on Pro, Max, Ultra, Team, and Enterprise plans. A project is one conversation where Claude starts a thread, a full session, for each task. To see where the tokens went, she opens **Project settings** and selects **Usage**. That view shows token use by thread and how much went to the project conversation. The conversation has its own share because Claude uses tokens reading what threads report and deciding what to do next.